A backend developer at a property management firm knows that several hundred leases were uploaded to the Claude API. His nightly inventory script reports exactly 20, and he suspects the rest were lost.

The number matches the default page size. List Files (`GET /v1/files`), part of the Claude API's beta Files API, returns 20 items per page unless the `limit` query parameter says otherwise. `limit` accepts any value from `1` to `1000`, so he can request much larger pages:

```bash
curl "https://api.anthropic.com/v1/files?limit=1000" \
    -H 'anthropic-version: 2026-10-21' \
    -H "Authorization: Bearer $ANTHROPIC_API_KEY"
```

A larger `limit` doesn't replace pagination: whenever the response's `next_page` cursor is not null, more results remain. `limit` also cannot be combined with `ids[]`, the parameter that restricts results to specific file IDs.